**We run Slack Enterprise Grid and share some channels across workspaces. Will Claude Tag respond in those?**

That depends on how the workspaces are paired, meaning linked to a Claude organization. When every workspace sharing the channel is paired to your Claude organization, Claude Tag answers. When they are paired to different Claude organizations, it doesn't. There is also a middle case: if one of the workspaces isn't paired to any Claude organization, Claude Tag can answer provided the app is installed for the entire Slack organization. If a Grid-shared channel is silent, compare the pairings of the workspaces involved and check how the app was installed.